Consider an agent in Claude Managed Agents (beta) that declares the Model Context Protocol (MCP) server `https://api.githubcopilot.com/mcp/` and runs in an environment with `limited` networking. If `api.githubcopilot.com` is not an allowed host, creating the session returns a 400 error. One remedy keeps the host check active and lists the host in the environment's `allowed_hosts` (C#, Go: `AllowedHosts`; Java, PHP: `allowedHosts`). The other remedy removes the check altogether by assigning `true` to the networking setting `allow_mcp_servers` (Go: `AllowMCPServers`; C#: `AllowMcpServers`; PHP: `allowMCPServers`; Java: `allowMcpServers`).